Returning `42`, `true`, `null`, `"string"` or a list like `[1, 2, 3]` as a tool's structured output is valid in the Model Context Protocol (MCP), as are objects like `{ "key": "value" }` and arrays of objects like `[{ "id": "abc" }, { "id": "xyz" }]`. The value has to match the schema that the tool declares in `outputSchema`, and it goes in the result's `structuredContent` field. SEP-2106, a Final proposal created 2026-01-06, made this possible. Because pre-SEP clients may refuse non-object values, servers sending an array or primitive MUST include the same JSON, serialized, in a `TextContent` block as a fallback.